**Do I need an issuer for Claude Desktop's bootstrap OIDC sign-in?**

*I was told `issuer` is mandatory, but I'd rather give the app our authorization and token endpoints directly. Possible?*

Yes, `issuer` is one of two options. In the `bootstrapOidc` object, which describes the OpenID Connect provider used to sign in to your bootstrap server, either set `issuer` to an HTTPS issuer with OIDC discovery, or set both `authorizationUrl` and `tokenUrl`. Those two are the HTTPS authorization and token endpoints, and Claude Desktop uses them together when no issuer is set:

```json
{
  "clientId": "YOUR_CLIENT_ID",
  "authorizationUrl": "https://idp.example.com/authorize",
  "tokenUrl": "https://idp.example.com/token",
  "scopes": "YOUR_SCOPES"
}
```

If you deploy through an MDM profile, write the object as one JSON string.